A chief of staff who owns his company's Claude organization has a short list for Claude in Slack: change which model it uses by default, add company-wide instructions, and keep it out of certain places. He has been hunting through Slack for these controls.

They are on the Claude Tag admin page, under Organization settings › Products. That page controls access, custom instructions, the default model and where Claude Tag may operate, each per scope. A scope is a level at which settings apply: the organization-wide Slack page, a workspace, or a single channel. The page also holds each channel's `How Claude participates` choice. An Owner changes it. On an Enterprise plan, a Claude Tag admin, whose custom role has the `Claude Tag Admin` permission, can manage most of it.